`expires_at` has three spellings across the Claude API and its SDKs: `expiresAt` in Java and PHP, `ExpiresAt` in C# and Go, and `expires_at` otherwise. The field comes back when a Google Cloud project's data controls are retrieved with the beta data controls API. For a retired key or bucket of Enterprise Frontier Safeguards (EFS, in beta on Google Cloud's Agent Platform), it holds the time until which that key or bucket must be kept.